Marta, a backend developer at a logistics firm, has a meeting on Friday where her manager wants to know whether her heavy use of an AI coding tool is worth it. She has a feeling that it helped, but she has nothing written down to show for it.

Receipts, a Claude Code plugin listed in the Claude plugin marketplace, is made for this kind of conversation. It generates a personal Claude Code impact report, and the listing names two purposes for it: justifying your usage to a manager, and preparing a self-review. The report draws on the user's own Claude Code session transcripts in ~/.claude/projects and on local git history, so it describes Marta's work specifically. She could bring the same report to Friday's meeting or reuse it when her self-review comes due.